**Worked example: fact-checking a paragraph about Claude in 2024**

An editor receives this draft sentence for a retrospective: "Anthropic changed its Consumer Terms of Service sometime in 2024, around when Claude got a phone app and a business plan." The sentence is vague in four places, and Anthropic's support article on that terms update settles each one.

*The date.* "Sometime in 2024" can be made exact. The changes to the Consumer Terms of Service took effect on May 1, 2024.

*The motive.* The draft gives no reason for the change. Anthropic's own explanation is that it reviews its policies and terms in order to give users the highest level of protection and clarity. The editor attributes this to Anthropic as its stated aim.

*The app.* "A phone app" hides the platform. The article announced an iOS app for Claude and named the Apple App Store as the place to get it.

*The plan.* "A business plan" has a name, the Team plan. The article called it new and aimed it at businesses looking to boost productivity through collaboration with Claude.

The corrected paragraph reads: "Anthropic's updated Consumer Terms of Service took effect on May 1, 2024. The company says it reviews its policies and terms to offer users the highest level of protection and clarity. Its article on the update also announced that Claude was available as an iOS app via the Apple App Store, and it described the new Team plan as a way for productivity-minded businesses to collaborate with Claude."